**Our release checklist is a big block in CLAUDE.md. Is that the right home for it?**

Anthropic's article "Steering Claude Code," dated June 18, 2026, advised against that. It said procedural instructions, meaning deploy workflows, release checklists, review processes and similar step-by-step material, belong in a skill rather than in CLAUDE.md. A skill is a folder in `.claude/skills/` with a `SKILL.md` file, and its full body loads only when it is invoked, whereas a root CLAUDE.md stays in context for the whole session. Claude Code ships with some skills already, and you are free to write custom ones, so your release checklist can become a skill of its own.